A merchant whose products are disapproved, or are not showing up in free listings, needs the cause diagnosed and the fixes put in order of priority. One plugin in the Claude marketplace on claude.com is listed for that job: Google Merchant Center - Automations.app. According to the listing, it starts from Merchant Center exports or authorized read-only reports, audits the product feeds, diagnoses disapprovals and gaps in free-listing visibility, and ranks the catalog, shipping and promotion fixes.